Asking the Zoom API for meetings once a minute uses up quota, and the Zoom plugin's `build-zoom-rest-api-app` skill (anthropics/knowledge-work-plugins) marks that pattern as the one to avoid:

```javascript
// DON'T: Poll every minute (wastes API quota)
setInterval(() => getMeetings(), 60000);
```

Its replacement is a route that receives events as they happen, passes the payload on when a meeting starts and answers 200:

```javascript
app.post('/webhook', (req, res) => {
  if (req.body.event === 'meeting.started') {
    handleMeetingStarted(req.body.payload);
  }
  res.status(200).send();
});
```

This real-time approach relies on Zoom webhooks.